Amara, a staff engineer, likes Opus to think through a refactor and Sonnet to carry out the edits. She has been switching models by hand in Claude Code, once before planning and again before the changes begin, and she often forgets the second switch.

Opus Plan Mode automates that pattern. Claude Code 1.0.77 (August 14, 2025) introduced it as a new setting in `/model` that ran Opus only in plan mode, where the work is planned, and Sonnet otherwise. Opus had been upgraded to version 4.1 shortly before, in 1.0.69 (August 5, 2025). Amara types `/model` and picks the setting.

Exceptions exist: version 2.1.361 (January 6, 2027) added a notice for when the `opusplan` alias plans with Sonnet, as it does in conversations past 200K tokens and where Opus isn't allowed.